For an internal dashboard, a front-end developer wants a panel showing the latest activity of a research agent at the top. Her current code fetches the session's history and reverses the list in the browser.

The List Events endpoint for Managed Agents sessions, a beta part of the Claude API, can sort in that direction already. Its optional `order` query parameter accepts `"asc"` or `"desc"` and sorts by each event's `processed_at` timestamp. When `order` is left out, it defaults to `asc`, which is chronological and explains why she kept seeing the oldest events first. Setting it to `desc` puts the most recently processed events at the front:

```
GET /v1/sessions/{session_id}/events?order=desc&limit=20
```

The `limit` parameter, with a maximum of 1000, keeps the panel short. A transcript meant to be read from beginning to end can simply use the default.